**`localhost` and `*.com` in Claude Tag domain entries**

`localhost` and `*.com` are examples of host values that the Claude Tag API refuses in a domain entry, the rule that allows or blocks requests for a Bundle. `localhost` is refused because the name has no dot. `*.com` is refused because it is a wildcard over a top-level domain. Forms such as `example.com` and `*.example.com` avoid both problems. The API is in beta and open to Claude Enterprise organizations only.